With a demo two days away, a developer building a birdwatching trip finder has no time to tune thresholds. Claude searches the web for recent sightings over and over, and she simply wants the oldest results to stop filling the conversation.

Tool result clearing, one strategy of the Claude API's beta context editing feature, can be enabled by naming its type and nothing else. The edit `{"type": "clear_tool_uses_20250919"}` is valid alone, and every other option stays at its default. By default, clearing starts when the prompt exceeds 100,000 input tokens, and the 3 most recent tool uses are kept. The full Python call:

```python
response = client.beta.messages.create(
    model="claude-opus-5-6",
    max_tokens=4096,
    messages=[{"role": "user", "content": "Find recent kingfisher sightings near Norwich"}],
    tools=[{"type": "web_search_20250305", "name": "web_search"}],
    betas=["context-management-2025-06-27"],
    context_management={"edits": [{"type": "clear_tool_uses_20250919"}]},
)
```

Each cleared result is replaced with placeholder text telling Claude that it was removed.